The Claude for Google Workspace sidebar, which sits beside an open file in Google Docs, Sheets, or Slides, has the same models, connectors, and skills that a user has in Claude. This holds when the user is signed in with their Claude account. Anthropic described the behavior when it announced the add-on's public beta on October 6, 2026.